Budget and resources is the dimension of the readiness matrix in Anthropic's Enterprise AI Transformation Guide that looks at how AI work is funded. Project-based funding places an organization at "Building foundation," a score of 1-2. An established annual AI budget places it at "Growing capability," a score of 3-4. A secured multi-year investment places it at "Transformation ready," a score of 5-6.